A subagent's finish notice can arrive late in Claude Code without anything being wrong. After the user interrupts a turn, for example with Esc, the notice is held until their next input and only then enters the conversation. This applies, in Claude Code v2.1.304 or later, to a subagent that a mod spawned and later resumed with `$.session.send`, when it completes between the interruption and that input. No retry or other handling is needed in the mod.